**I've figured out `prompt.submit` for what the user types. But Claude also reads a system prompt, some opening context, and skill instructions. Can a mod touch those too?**

Yes. Claude Code gives mods three more events that cover the rest of what Claude reads:

- `prompt.section` is the event for each section of the system prompt.
- `prompt.context` is the event for the context that is sent along with the first message.
- `skill.prompt` is the event for a skill's text.

You register a hook, meaning an event handler function, for any of them with `on(eventName, handler)`, just as you do for `prompt.submit`. Pick the event by the text you want to change: the user's prompt belongs to `prompt.submit`, a system prompt section to `prompt.section`, and a skill's instructions to `skill.prompt`.